For work on meetings, recordings, summaries, and meeting assets, the Zoom Plugin for Claude relies on Zoom-hosted MCP workflows served from `https://mcp-us.zoom.us/mcp/zoom/streamable`. The connector pointing at that address is named `zoom-mcp`. It appears in the table of included MCP servers in the plugin's CONNECTORS.md, part of Anthropic's knowledge-work-plugins repository.